**Q: My project is a regular Xcode app and I'd rather not edit a manifest by hand. How does Claude for Foundation Models get in?**

Use the menu: choose **File** > **Add Package Dependencies…** in Xcode 27 (beta) and enter `https://github.com/anthropics/ClaudeForFoundationModels.git`. Projects with a `Package.swift` can declare it there instead:

```swift
dependencies: [
  .package(url: "https://github.com/anthropics/ClaudeForFoundationModels.git", from: "0.1.0")
]
```

Two steps remain whichever route you take. Add `ClaudeForFoundationModels` to your target's dependencies, then import it next to Apple's framework in your Swift files:

```swift
import FoundationModels
import ClaudeForFoundationModels
```

The package is in beta and makes Claude available through Apple's Foundation Models framework on iOS 27, macOS 27, visionOS 27 or watchOS 27, which are also betas.